**Q: Am I right that in Claude Code 2.1.210 the model behind auto mode's permission checks stays the same for a whole session?**

Yes. Auto mode relies on a permission classifier, and Claude Code 2.1.210 made that classifier default to Sonnet 5 for external sessions. The choice is validated on the session's first request and then pinned for the session, so it holds from that first request until the session ends. Two conditions are worth keeping in mind: Sonnet 5 is described as the default, and the change is stated for external sessions. The 2.1.210 changelog lists it as an improvement to auto mode.